**Q: Every single edit in my session's mods folder asks for permission now. I get that Claude Code got stricter, but every one?**

More prompts are expected, but a prompt on every edit has a known fix. Claude Code 2.1.326 (November 16, 2026) changed edits in a session's mods folder to ask more often. It also changed sandboxed commands so that they write to fewer folders.

If every edit asks, look in the mods folder for a link that points to an unreadable path or to a network path, and remove any that you find. Even with such links gone, edits there can still ask more often than they did before 2.1.326.